The Smart Embed CRM integration scenario in the Zoom plugin, a partner-built plugin in Anthropic's knowledge-work-plugins repository, ends with an instruction about versions: keep feature flags aligned with the Smart Embed version path. It is the fourth and last step of a flow that embeds the Zoom Contact Center softphone in a CRM through the Smart Embed iframe, after event handling, contact search and screen-pop routing.